An independent bookstore chain has decided not to edit its login server's IP allowlist. Its developer needs a checklist for getting the inventory agent's sign-in traffic through the private connection instead.

MCP tunnels on Claude Platform (research preview) can carry the backend-to-backend OAuth calls after three changes.

1. Give the tunnel's proxy a route for the authorization server, then restart it with `docker compose restart mcp-proxy` or `helm upgrade`:

```yaml
routes:
  mcp: http://your-mcp-server:8080
  auth: http://your-auth-server:8080
```

2. Serve split-endpoint discovery metadata at `/.well-known/oauth-authorization-server`, with `authorization_endpoint` on the existing allowlisted hostname and everything else on the tunnel.
3. Point the MCP server at the tunnel issuer by listing `https://auth.<tunnel-domain>` under `authorization_servers` in its `/.well-known/oauth-protected-resource` response.

Anthropic's back end then reaches `/token`, `/register` and the discovery documents through the tunnel.